Per-message `effort` (effort set in a system message's `output_config`, in beta) has two model lists on Amazon Bedrock. Claude in Amazon Bedrock supports Claude Fable 5.1, Mythos 5.1 and Opus 5.5. The InvokeModel API supports Claude Opus 5.6, Sonnet 5.6, Fable 5.2, Mythos 5.2, Fable 5.1 and Opus 5.5, with the beta value placed in the request body:

```json
{ "anthropic_beta": ["mid-conversation-output-config-2026-07-01"] }
```